# Decision Guide: Finding a Business by Category in Powered by Claude

Powered by Claude is a page on claude.com where Anthropic gathers a curated set of businesses that use Claude "to build better, faster, and safer." Every entry carries category tags, and some entries carry several. This guide matches three kinds of interest to three of the listed companies: Trail of Bits, Triple Whale and Vanta. Uptycs is another business on the same page.

**If the interest is vulnerabilities in source code, read the Trail of Bits entry.** Its listing says the company uses Claude to enhance program analysis for security and vulnerability research in source code. Of the three companies in this guide, it has the most tags, appearing under Cybersecurity, under Data and analytics, and under Coding tools.

**If the interest is business decisions, read the Triple Whale entry.** The directory places Triple Whale under Business intelligence, its only tag. The description is one sentence: "Triple Whale is the agent-powered intelligence platform for faster, more confident decisions across your business."

**If the interest is compliance data, read the Vanta entry.** Vanta is tagged Cybersecurity. Its listing explains that it integrates with Claude via the Model Context Protocol, and that this integration supplies a natural language interface for compliance data.

A shared tag does not mean a shared use. Trail of Bits and Vanta are both under Cybersecurity, yet one describes analyzing programs for vulnerabilities and the other describes a language interface to compliance data, so the listing text tells more than the category alone.